`severity` is a field inside the `payload` object of an event sent to `/v2/enqueue`, the alert endpoint of the PagerDuty Events API v2. It takes one of four values: `critical`, `error`, `warning` or `info`. The endpoint reference of the `pagerduty-api` skill in Anthropic's claude-tag-plugins repository lists the choices with `|` between them:

```json
"severity": "critical" | "error" | "warning" | "info"
```